A toggle locked in the on position is the expected sight for a linked Claude Console organization (one under a Claude Enterprise parent) with Enterprise Frontier Safeguards. It is the **Compliance API** toggle, found on the Console's Compliance page (`platform.claude.com/data-controls/compliance`), and it confirms that the Compliance API is running. A script can confirm the same thing by looking for the value `enabled` in `state.type`. That field comes from the Admin API's Get Compliance Settings endpoint, called with the new Console Admin API key made after the terms were accepted.